**If `GET /v1/compliance/transparency_log/keys` returns a key, that makes it trusted by definition, right? That's how I built our verifier for the Claude Compliance API.**

No. For the Access Transparency log, which is in beta, legitimacy comes from the published key fingerprints table that Anthropic maintains in its documentation, outside the API. A signing key missing from that table is not legitimate, no matter what the keys endpoint sends back. Your verifier should therefore match each key's fingerprint (the SHA-256 of its DER `SubjectPublicKeyInfo`) against the table before trusting it. Retirement does not explain an absence either: retired keys remain in the table along with their service dates.